**Breaking down Claude Enterprise spend by project and project tag**

Organizations on Claude Enterprise often need to know what each claude.ai project costs and which internal budget should pay for it. The Usage and Cost Analytics API answers this by grouping usage and cost by project, by project tag, or by the two together. The capability is in beta, under the beta header `analytics-usage-cost-2026-08-24`.

A project tag is a label that your organization attaches to a claude.ai project. It has two parts: a tag key, such as `cost_code`, and a value, such as `CC-4410`. You apply tags in claude.ai or through the Admin API.

When a report is grouped by both dimensions, every pairing of project and tag value that has usage or cost gets its own row. A month might look like this, with project names substituted for the IDs that the report actually returns:

| Project | `cost_code` | Cost (USD) |
| --- | --- | --- |
| Market analysis | `CC-4410` | $864 |
| `null` | `null` | $500 |
| Contract review | `CC-4410` | $300 |
| Office move | `null` | $150 |

A `null` in the project column means the usage had no project, and a `null` in the tag column means it had no value. If the same month is grouped by `cost_code` alone, it collapses to two rows: `CC-4410` at $1,164 and `null` at $650.

Two rules govern how usage is attributed. First, usage belongs to whatever value its project carried at the moment the usage happened, so later tag edits leave history in place. Second, these reports read only the project's own tags. Usage outside any project has no tag value here, even when its chat or session was tagged.